With a weekend hackathon starting, a student plans a bot that turns public transit timetables into a commute planner. He has blocked out Saturday morning for renting a server on which the agent can execute code.

He can skip that. For anyone new to Claude Managed Agents (beta) or unsure which setup to pick, the recommended start is a cloud environment, the default option. Anthropic runs an isolated container for each session with common languages and tools already installed, which leaves nothing to host. The quickstart, Get started with Claude Managed Agents, uses a cloud environment too, so following it puts him on this path. The alternative, a self-hosted sandbox, runs tools on your own machines and should be chosen only if tools must run on infrastructure you control. A timetable bot has no such requirement.